**What does someone see in Claude for Word when the open document has a blocked label? And is the block guaranteed?**

The pane shows a message instead of Claude working with the document. Under sensitivity label blocking (beta, Enterprise plans), Claude for Excel, PowerPoint, Word, and Outlook doesn't work with an open document, email, or draft that has a blocked Microsoft Purview sensitivity label. The same happens when Claude can't check the label.

The block isn't guaranteed at every moment. If an add-in can't load your organization's list of blocked labels, Claude may read and work with content that has a blocked label until the list loads. Label blocking shouldn't replace your organization's own access controls.